Restarting a self-hosted Claude Managed Agents server erases its data when it uses the default store, `memory`. Keeping data in PostgreSQL instead takes two settings: `store.backend` set to `postgres` (variable `CMA_STORE__BACKEND`), and the connection string in `store.database_url` (variable `CMA_STORE__DATABASE_URL`), which that backend requires. Database settings such as `store.pool_max_conns`, `store.event_poll_interval`, and `store.credentials_encryption_key` are for the `postgres` backend alone.